**My test runs have created a lot of Claude Managed Agents sessions. How long do their transcripts hang around, and is cleanup my job?**

They persist until you delete them, so cleanup is up to you. A Managed Agents session is a stateful resource, and its transcript stays stored after the agent's work is done. If you want the test transcripts gone, add a deletion step to your workflow. This persistence is part of the data handling terms for Managed Agents, which is in beta (header `managed-agents-2026-04-01`) and is not eligible for zero data retention (ZDR), except for self-hosted Managed Agents under Legacy ZDR.